A front-end developer reviewing how Claude is instructed to build interactive art pages wants to know where the page's markup comes from: a blank file, or something existing. Anthropic's algorithmic-art skill, in the anthropics/skills GitHub repository, answers in Step 0 of its p5.js implementation, headed "READ THE TEMPLATE FIRST."

Before writing any HTML, Claude is told to read `templates/viewer.html` using the Read tool, then study its exact structure, styling and Anthropic branding. The instruction is to use that file as the "LITERAL STARTING POINT - not just inspiration." Creating HTML from scratch appears on the skill's list of things to avoid, while copying the template's exact HTML structure is listed as a practice to follow.

The skill states its reasoning briefly: "The template is the foundation. Build on it, don't rebuild it."